When someone asks @claude to chart, graph, plot, or visualize a table of data and expects more polish than matplotlib's raw defaults give, Anthropic publishes a skill for that request. It can deliver a PNG, an SVG, or an interactive HTML file that is self-contained, and it covers bar, line, area, pie, scatter and timeseries charts along with any other form the data needs. The charts are assembled from the chartkit primitives. This skill is named graphing, and it lives in the claude-tag-data-viz plugin of the anthropics/claude-tag-plugins repository on GitHub.